**Q: Zoom embedded web client: which fields go into the join call?**

For Component View, the Zoom Meeting SDK web mode that embeds a meeting in a DOM element, the Zoom plugin's Embed Meetings guide shows two versions of `client.join()`. The plugin lives in Anthropic's knowledge-work-plugins repository. Its quick start passes four fields: `sdkKey`, `signature`, `meetingNumber` and `userName`. The fuller setup example keeps those four and adds `password` and `userEmail`, for six in total:

```javascript
await client.join({
  sdkKey: SDK_KEY,
  signature: signature,
  meetingNumber: '123456789',
  password: 'password',
  userName: 'John Doe',
  userEmail: 'john@example.com'
});
```

Here `client` is the object returned by `ZoomMtgEmbedded.createClient()`, and the join call comes after `client.init()`.